# Decision guide: an unfamiliar session in Claude for Government

The **Sessions** tab of the Claude for Government web portal lists a user's active sign-ins. This guide covers what to do when a row doesn't match anything you remember.

**Can the list tell you which device it is?** It cannot. IP addresses, locations, device names and browser details are not displayed. You can see whether a session belongs to a browser or an application and when it began, but two browser sessions can't be distinguished by device.

**Should you wait until you know more?** No. Sign out a session you don't recognize right away.

**Which button fits?**

| Situation | Choice | Effect |
|---|---|---|
| One specific row is unfamiliar | **Sign out** on that row | Ends that session only |
| You want to be certain everything is cleared | **Sign out *N* other sessions**, below the list | Ends every session except the one you are using |

Both choices leave your current session running. Neither asks for confirmation, so the revocation takes effect the moment you select the button.

**When should you escalate?** Report the matter to your organization's administrator in two cases: an unrecognized session shows up again after you have signed it out, or something else about the list looks wrong. The administrator can investigate through your agency's identity system.